**Our team lead offered to put her own Claude key into the production queue worker since she "has the most access anyway." Any downside?**

Yes: the worker would depend on her staying. A personal Developer API key acts as its owner, with that person's roles, and it stops working when she leaves the organization or is removed from it. An unattended queue worker would lose access to Claude at that moment.

Give the worker a service account key. It acts as a service account, so one person's departure doesn't affect it. Like a personal key, it's tied to an identity and doesn't outlive it: it stops working when the service account is archived. An organization admin has to create it. Your lead's personal key is better kept for tools that only she runs.